**Is there a built-in streaming helper in the Anthropic Ruby SDK, or do I have to stitch the chunks into a message myself?**

You don't have to assemble the message yourself. The Anthropic Ruby SDK's streaming helper is `client.messages.stream`, which returns a `MessageStream`. That object does two jobs: it is a Ruby `Enumerable` that emits events as the response arrives, and it accumulates messages along the way. You can iterate over it with `each` to react to events, and you can ask it for the assembled message afterwards. Here `anthropic` is your client object:

```ruby
stream = anthropic.messages.stream(
  max_tokens: 1024,
  messages: [{role: :user, content: "Say hello there!"}],
  model: :"claude-sonnet-5-6"
)

stream.each do |event|
  puts(event.class)
end

puts(stream.accumulated_message.to_json)
```